Marisol recruits for a mid-sized logistics company, and every time a finalist is chosen she spends an afternoon juggling three chores. She fills in the offer letter, writes a friendly note to the candidate, and throws together slides to show on the call.

Claude Academy has a use case for this job, called "Offer process." It is an HR workflow for Claude Cowork, listed at 10 minutes. It shows how to have Claude assemble an offer package for a finalist in three parts: an email to the candidate, the offer fields filled in, and an HTML deck ready to screenshare.

The steps run in order. Marisol sets up a working folder with her source files, pastes one prompt that requests all three pieces, and reviews the results. Later steps cover saving the work as a skill, scheduling it, and sharing it with teammates.